Someone trimming the headers on a Claude API call that regenerates an organization webhook signing secret (`POST /v1/organizations/webhooks/{webhook_endpoint_id}/regenerate_signing_secret`) can drop the version header but must keep the beta one. The required beta value is `webhooks-2026-10-07`, and a request lacking it gets a `404`. It travels in `anthropic-beta`, which is typed as an array of beta values. The header that may be omitted is `anthropic-version`, an optional string with a value such as `2026-10-21`.